A support engineer, Callum, built a Claude Code viewer for customer bug reports. A very long report stops partway down, and a version that passes a huge parsed JSON object into an element is refused outright.

The viewer is a mod, a plugin whose `ui.render` hook returns a tree of elements, and two limits explain the results. For text in one tree, only the first 100,000 characters are drawn. Separately, on Claude Code v2.1.326 or later, a tree is measured together with its prop values, the settings given to each element. Claude Code refuses anything `nested more than 100 lists and objects deep` or with `more than 1000000 values once written out`.

Callum should show long reports one portion at a time and pass elements only the fields they display.